# Briefing: cloud providers and the Claude Code Base Action

**Subject.** The Claude Code Base Action runs Claude Code within GitHub Actions workflows, and it has to authenticate with Claude through some provider.

**Methods.** Under the heading "Using Cloud Providers", the action's README names three:

| Method | What it requires |
| --- | --- |
| Direct Anthropic API (default) | An API key or an OAuth token |
| Amazon Bedrock | OIDC authentication |
| Google Vertex AI | OIDC authentication |

Bedrock and Vertex use OIDC authentication exclusively. In the README's examples, an earlier workflow step sets it up: `aws-actions/configure-aws-credentials@v4` for Bedrock and `google-github-actions/auth@v2` for Vertex AI. The inputs `use_bedrock` and `use_vertex`, both `'false'` by default, select the provider.

**Model access on Bedrock.** For certain models, Bedrock automatically uses cross-region inference profiles, meaning profiles that span more than one AWS region. Anyone using such a model must request, and be granted, access to the Claude models in all regions that the inference profile uses.

**Bedrock endpoint.** The API endpoint URL is constructed automatically from the `AWS_REGION` environment variable. One example of the result is `https://bedrock-runtime.us-west-2.amazonaws.com`. Setting the `ANTHROPIC_BEDROCK_BASE_URL` environment variable overrides the constructed address.

**Actions for a team adopting Bedrock.** Configure OIDC authentication with AWS, set `use_bedrock: "true"`, and obtain model access in every region of the inference profile where one applies. Set `ANTHROPIC_BEDROCK_BASE_URL` when an endpoint other than the one derived from `AWS_REGION` is wanted.